**Lab exercise: pin down Go SDK response decoding with a test**

A short Go test shows how the Anthropic Go SDK represents data returned by the Claude API. The illustrative `Animal` type below follows the SDK's pattern for response structs: plain value fields with no pointers or wrappers, plus a metadata struct named `JSON`.

```go
type Animal struct {
	Name   string `json:"name" api:"nullable"`
	Owners int    `json:"owners"`
	Age    int    `json:"age"`
	JSON   struct {
		Name        respjson.Field
		Owners      respjson.Field
		Age         respjson.Field
		ExtraFields map[string]respjson.Field
	} `json:"-"`
}

var res Animal
json.Unmarshal([]byte(`{"owners": 1, "name": null}`), &res)
```

**Step 1: assert the values.** Expect `res.Owners` to be 1, `res.Name` to be `""` and `res.Age` to be 0. The `api:"nullable"` tag says that `name` may arrive as `null`, but the field is still a `string`, so `null` reads as an empty string.

**Step 2: assert validity.** Each property has one `respjson.Field` inside `JSON`, which is tagged `json:"-"`. Its `.Valid()` method returns true only when three things hold: the property was present, it wasn't `null`, and it unmarshaled successfully. `Owners` passes, while `Name` and `Age` fail and therefore hold zero values.

**Step 3: assert the raw text.** `.Raw()` separates the two invalid fields.

```go
res.JSON.Owners.Raw()                  // "1"
res.JSON.Name.Raw() == respjson.Null   // true, the text "null"
res.JSON.Age.Raw() == respjson.Omitted // true, the text ""
```

**Step 4: add an undeclared key.** Put a `my_unexpected_field` property in the input. `Animal` has no field for it, so it lands in the `ExtraFields` map, and `res.JSON.ExtraFields["my_unexpected_field"].Raw()` returns its JSON. The same map gives access to data from API features that the SDK doesn't model yet.